`peer-video-state-change` is a Zoom Video SDK event that fires when another participant's video turns on or off. Its payload contains `action` and `userId`. The `build-zoom-video-sdk-app` skill in the partner-built Zoom plugin for Claude lists it as a required event. In the skill's handler, an `action` of `'Start'` attaches the participant's video at `VideoQuality.Video_360P` and appends the returned element, and any other action detaches it.

```javascript
client.on('peer-video-state-change', async (payload) => {
  const { action, userId } = payload;
  if (action === 'Start') {
    const el = await stream.attachVideo(userId, VideoQuality.Video_360P);
    container.appendChild(el);
  } else {
    await stream.detachVideo(userId);
  }
});
```